A phishing email fooled an administrator at a sailing school, and her Claude login may be in someone else's hands. The team has since permanently retired its early private link to the course booking tools and would like to call the incident finished.

For a research preview MCP tunnel whose claude.ai banner says "This is a beta tunnel," revoking Tunnels API keys, removing connectors, archiving and notifying Anthropic may not complete the response. The team also follows the first of these cases that applies:

- **A private key, cluster, or host could be exposed:** follow the compromised MCP tunnel response, which also covers an Owner's account that could be exposed.
- **An Owner's account could be exposed:** secure it and check each tunnel.

Only the Owner's account is in doubt at the school, so the second case applies.